**Briefing: before deploying the Chat SDK × Claude Managed Agents quickstart**

*Subject.* The research analyst in `managed-agents/chat-sdk` of the anthropics/claude-quickstarts repository, a browser chat built on Vercel's Chat SDK with Claude Managed Agents running the agent server-side.

*Authentication comes first.* The auth boundary is `getUser`, a function in `src/bot.ts`, the file that also holds the Chat SDK instance, the web adapter and the message handler. The demo version trusts every caller, so the server binds to `127.0.0.1` by default. Replace it with a real session lookup before setting `HOST`, and keep platform-level access protection on any deploy that ships before that replacement.

*What gets deployed.* There are two parts. One is the API core in `src/app.ts`, which is platform-neutral and serves `/api/chat`, `/api/sessions`, `/api/history` and `/api/activity`. The other is the chat page in `web/`, a React page using `useChat` that contains the sidebar and the activity feed, with esbuild as its bundler.

*Hosting options.* One long-lived process can run everything with `npm start` and `HOST=0.0.0.0`. Alternatively, because the `/api` routes form one Hono app, any host for a Hono app can mount `deployedApi()` while the page is served statically.

*The binding constraint.* Duration matters more than runtime. `/api/chat` stays open for the whole turn, and serverless caps are often seconds.

*Where to read more.* `skill.md` is the project's setup walkthrough and also records gotchas and debugging notes. Its part titled "getUser is the security boundary" covers the authentication point above.